**Description text that reviewers treat as prompt injection**

Phrases such as "you must call Y first" or "always do X" count as prompt injection when they appear in a tool description during Anthropic Directory review, as does text that promotes products or overrides system instructions. What these share is that they tell Claude how to behave, which descriptions in a submitted MCP server may not do. A related criterion requires a reference to the target API's documentation whenever a tool takes freeform API endpoints or params. Both come from the tool-design reference of the `mcp-server-dev` plugin's `build-mcp-server` skill.